**Question: My support bot attaches one product manual to dozens of Claude calls a day. Can the manual live on the server side, with each call just pointing at it?**

It can, with the Claude Files API. You upload the manual a single time and receive a file ID. Each later Messages API request names that ID as `file_id` in a content block, so the file isn't uploaded again for every call. In Python (SDK 0.124.0 or later, no beta header):

```python
import anthropic
from pathlib import Path

client = anthropic.Anthropic()
manual = client.files.upload(file=Path("manual.pdf"))

block = {
    "type": "document",
    "source": {"type": "file", "file_id": manual.id},
}
```

Place `block` in the user message's `content` list on any request that needs the manual. The content used in messages is still billed as input tokens, and the Files API isn't available on Amazon Bedrock or Google Vertex AI.